**Q:** Sorry if this is basic, but my manager wants our articles set up for featured snippets and I don't know what to change. Does Anthropic's marketing plugin say how to format for them?

**A:** Yes, briefly. The `content-creation` skill in the marketing plugin, found in Anthropic's knowledge-work-plugins GitHub repository, recommends structuring content for featured snippets and names three formats for doing so: definition paragraphs, numbered lists and tables. The recommendation is part of the skill's guidance on integrating content with SEO (search engine optimization). That guidance also advises covering a topic comprehensively, answering related questions and refreshing high-performing content regularly.